A `Workspace not trusted` error from a script that launches a Claude Code background session means the directory has not been trusted and there was no way to ask. Where no dialog can appear, Claude Code exits with that error. In a terminal the same situation plays out differently: the workspace trust dialog opens first, the session begins once you accept, and declining ends the command without creating one. Both behaviors belong to `claude --bg`, which starts sessions for agent view, a research-preview feature.